Buyers at a wholesale flower importer occasionally receive two text messages for one finished order plan. The developer had tried to block repeats by remembering the arrival time of each notification, but a repeated notification arrives at a new time, so it slips through.

These repeats are retries of a Claude Managed Agents webhook, the signed POST that Anthropic sends when a resource such as a session changes state. The envelope's top-level `id` is assigned per event, not per delivery attempt, so every retry carries it unchanged. That makes it the deduplication key. With the Python SDK in Flask:

```python
event = client.beta.webhooks.unwrap(
    request.get_data(as_text=True),
    headers=dict(request.headers),
)
if event.id in seen_event_ids:
    return "", 204
seen_event_ids.add(event.id)
```

The duplicate still gets a 204, because any 2xx response acknowledges the delivery. Only the first arrival goes on to text the buyer.